**We don't run Claude Code in the cloud at all, only Remote Control from our laptops. So the "Share cloud sessions" org setting doesn't apply to us, right?**

It does apply, despite the name. **Share cloud sessions**, found in **Organization settings > Data and privacy**, has to be on before anyone in your organization can share a Remote Control session, which is a local Claude Code session that you continue from another device. The same setting governs cloud sessions and Remote Control sessions.

With it off, **Share** appears dimmed with "Sharing is disabled by your organization." Ask an Owner to turn it on. Some compliance configurations prevent sharing even after that.